`initialEvents` and `InitialEvents` are SDK-specific spellings of `initial_events`, the optional list of events sent when a Claude Managed Agents (beta) session is created. Java and PHP use `initialEvents`, whereas C# and Go use `InitialEvents`. The field that identifies the session's agent varies too: what Python code passes as `agent` is written `Agent` in C# and Go.

| Field | Java, PHP | C#, Go |
| --- | --- | --- |
| `initial_events` | `initialEvents` | `InitialEvents` |
| `agent` | `agent` | `Agent` |